**Keeping model judgments out of the rule engine**

Calling a model from inside the rule engine would break the deterministic design of the Claude Cookbook content moderation pipeline. Judgment questions, such as whether a depicted person looks under 25, are settled earlier, in the one extraction call that reads each piece of content into typed fields. The engine later compares the answer as a plain value and stays pure, and a null answer is sent to review like any other undetermined value. Fields answered this way are the pipeline's derived fields, declared under `derived_fields`.